**I pasted the digest into `--parameter-overrides` but called the stack `anthropic-storage-prod`. The deploy errored out. Did I leave anything half-built?**

Nothing changed in your account. The CloudFormation template for Enterprise Frontier Safeguards (EFS) storage checks that the stack is named `anthropic-storage-<RoleDigest value>`, where `RoleDigest` is the 20-character parameter that also goes into the role names. When the name doesn't match, the deploy stops with an error that mentions `Fn::Select`.

Run the command again with the correct digest in both places: after `anthropic-storage-` in `--stack-name`, and in `RoleDigest=`.

An existing stack under some other name is a different case. It cannot take this template file, so keep that stack as it is and contact Anthropic.